Four pieces of software have to be on a user's Mac before 1Password can fill logins during Claude's browser tasks. Two come from 1Password: its desktop app and its browser extension. The other two are Claude Desktop and Claude in Chrome, the extension that lets Claude act on websites. These are the requirements for 1Password for Claude. The Team or Enterprise organization must also have the integration enabled, since it is off by default, and after that eligible users find it surfaced inside Claude Desktop.